Yusuke Kaji, General Manager of AI for Business at Rakuten, explained how the company judges its AI work in Anthropic's case study on Rakuten's use of Claude Code. "Speed and ROI are our key metrics," he said. "We measure success by how quickly we can deliver value to customers, not just how fast AI can write code." On the goal for Rakuten's teams, Kaji said: "It's about multiplying what each team can achieve, not just automating existing tasks."